Tomás, a freelance data analyst, has an Anthropic API key and a free evening. He wants to go from an empty folder to a running practice agent without guessing where the key belongs or in what order to do things.

The Agent SDK Workshop (anthropics/agent-sdk-workshop), a hands-on course for the Claude Agent SDK for Python, has a five-step setup that needs Python 3.10 or later:

```bash
git clone <repo-url> agent-sdk-workshop
cd agent-sdk-workshop
pip install -r requirements.txt
cp .env.example .env
# edit .env and paste your key after ANTHROPIC_API_KEY=
./workshop check
./workshop demo
```

He clones the repository and enters it, installs the dependencies, and copies the example environment file to `.env`, where the key goes after `ANTHROPIC_API_KEY=`. Next, `./workshop check` verifies the setup, and `./workshop demo` starts the first exercise. On Windows he would type `python workshop check` instead.